You have a short string of text and want `claude-opus-5-6` to answer from it while showing which characters back the answer. In Python, wrap the string in a block of type `document` whose `source` has type `text` and media type `text/plain`, then place the question after it in the same user message of a Messages API request:

```python
client = anthropic.Anthropic()

document = {
    "type": "document",
    "source": {
        "type": "text",
        "media_type": "text/plain",
        "data": "The grass is green. The sky is blue.",
    },
    "title": "My Document",
    "context": "This is a trustworthy document.",
    "citations": {"enabled": True},
}

response = client.messages.create(
    model="claude-opus-5-6",
    max_tokens=1024,
    messages=[
        {
            "role": "user",
            "content": [
                document,
                {"type": "text", "text": "What color is the sky?"},
            ],
        }
    ],
)
```

The entry `"citations": {"enabled": True}` is what switches on the Claude API's citations feature for that document.